Enterprise Frontier Safeguards (EFS) setup is done per workspace on Claude Platform on AWS and on Claude Models on Google Cloud (Anthropic managed). You turn EFS on for a workspace, and you choose the storage and the key for that workspace. EFS is in beta. On both platforms it requires your own bucket for Sealed Safety Data, Transcripts, and Safety Cases.